An integrations engineer has several approved aggregation rules and wants to know whether they can be submitted together, and how she will tell which ones went through.

TRES Finance creates rollup rules, which consolidate repetitive sub-transactions into one entry per day or month, with the GraphQL mutation `createSubTransactionRollupRules`. The tres-rollup-rules skill in the TRES Finance plugin for Claude Code runs it through the `execute` tool of the TRES Finance MCP connector. The mutation accepts a batch, typed as `[RollupRuleCreationRequest]!`, so all approved rules can go in one call:

```graphql
mutation CreateRollupRules($rules: [RollupRuleCreationRequest]!) {
  createSubTransactionRollupRules(rules: $rules) {
    results {
      rollupRuleId
      validationIssues { blocking type message }
    }
  }
}
```

The response holds per-rule `results`. Each result carries `rollupRuleId` and a `validationIssues` field whose issues have `blocking`, `type` and `message`, so she can check the outcome of every rule separately.